To have a second Claude model pick up where a refused response stopped, send that partial output back as the last message, after two cleanups. Filter out every `tool_use` block, and if the final remaining block is text, apply `rstrip()` to it. With the Python SDK, where `response` is the refusal and `messages` the original conversation:

```python
blocks = [b for b in response.content if b.type != "tool_use"]
if blocks and blocks[-1].type == "text":
    blocks[-1] = blocks[-1].model_copy(update={"text": blocks[-1].text.rstrip()})
retry_messages = [*messages, {"role": "assistant", "content": blocks}]
```

Sent with the refusal's token in `fallback_credit_token`, this is the continuation retry of fallback credit, the `fallback-credit-2026-07-01` beta.